An architect is deciding how deeply to wire a still-maturing Model Context Protocol (MCP) add-on into his client. He can keep it as a separate optional module or plan for it to become ordinary protocol behavior.

The signal he needs is the intended destination that each Beta extension states under SEP-3392 (Extension Lifecycle, Final, created 2026-09-25). There are two possibilities. An extension heading for Core will later be defined by core protocol revisions, and its identifier will stop being advertised. One heading for Stable stays an extension outside the core specification.

For `ext-skills`, `ext-tasks` and `ext-server-card`, classified Beta by the SEP, the Extension Maintainers record the destination on the extensions page of the MCP website. The destination is not binding, because Beta exists to gather the evidence that decides it, so his design should tolerate either outcome.